**Q: If I'm the estimator, how do I check what the claude-for-manufacturing intake form pulled out of an RFQ package without reading the whole thing again?**

Every field on the form carries where it came from, meaning which file and which page, so you can verify a value without re-reading the package. The references sit in objects named `field_sources`, which map a field name to its `source_ref`. They exist at two levels. The inquiry-level `field_sources` object covers every header field and every commercial-term field (`payment`, `freight`, `packaging`, `liability`). Each line item also has its own `field_sources`, scoped to that line. Commercial terms are never nested inside a line item's `field_sources`, so look for their references at the inquiry level.